**If I shut my laptop halfway through a Claude Cowork job, I assume it stops and I have to restart it in the morning?**

It doesn't stop. Claude Cowork keeps going after you close your laptop, and you come back to the deck, spreadsheet or research it was producing. You can also schedule a task for any cadence, and it will run unattended. For large projects, Cowork splits the work into chunks that run together instead of one after another, so Claude can be drafting while it researches and organizes at the same time. What reaches you at the end is the assembled work, ready for your review.